A design-review agent pulls screenshots from an MCP server. After a refusal hands the work to a backup model, the feedback stops mentioning the pictures, with no error anywhere.

With server-side fallback (beta on the Claude API, header `server-side-fallback-2026-07-01`), images from MCP tools are silently left out once a fallback model takes over. The tools themselves remain: server tools, the MCP connector and the advisor tool carry over, and the fallback model can call them.

Two tool features limit which models the agent may name in its `fallbacks` list. If the request uses forced tool use, every listed model has to accept it. If it uses async tools, every listed model has to support them. With `"fallbacks": "default"`, where the refusal's category picks the model, routing skips models lacking async tool support.